**Strict tools and structured outputs do not remove the need for failure handling on Claude Sonnet 5.6**

Strict tools and structured outputs both rely on a schema that the developer supplies. On Claude Sonnet 5.6, an application using either feature still needs code that handles output that fails the schema. The schemas themselves also need an edit: nonstandard keywords should be removed. Neither step is tied to a particular starting model, so both apply to every Messages API migration to Claude Sonnet 5.6 that uses these features.